**Business information that stays out of MCP finance discussions**

Pricing, costs, margins, customer lists, market segmentation and competitive strategy are kinds of competitively sensitive or non-public business information. When participants from regulated financial institutions gather to work on Model Context Protocol (MCP) adoption and interoperability problems, these subjects are excluded under the MCP Antitrust Policy. The group whose charter sets that exclusion is the Financial Services Interest Group (FSIG).